Only three settings sources in Claude Code can supply the screen reader option: user settings, managed settings, and `--settings`. This restriction has held since version 2.1.305, although Anthropic listed it in the changelog under 2.1.307. It covers two forms of the option, namely `CLAUDE_AX_SCREEN_READER` inside a settings `env` block and the `axScreenReader` setting.